After every change to her flashcard widget, Priya, a language tutor who codes as a hobby, pastes her stylesheet and script into the HTML page by hand so the widget is one self-contained file for an AI chat host. She has forgotten the step twice.

Vite can do this during the build. Her widget is an MCP App, an interactive UI served through the Model Context Protocol, and it renders in a secure iframe with deny-by-default CSP (Content Security Policy). Bundling the assets into the HTML is one way to work with that; configuring CSP is the other. This `vite.config.ts` does the bundling:

```typescript
import { defineConfig } from "vite";
import { viteSingleFile } from "vite-plugin-singlefile";

export default defineConfig({
  plugins: [viteSingleFile()],
  build: {
    outDir: "dist",
    rollupOptions: {
      input: "mcp-app.html",
    },
  },
});
```

The entry point is `mcp-app.html`, the `viteSingleFile()` plugin produces one HTML file, and the output goes to `dist`.